**Q: I'm writing picker questions in the QuickDesign skill's style. I believe I shouldn't add my own "Other" choice. Is that so, and what else is required?**

That's so: the UI auto-adds an "Other" option for free-text input, and the QuickDesign skill (anthropics/claude-plugins-community) says never to include one yourself.

For each question sent through the `AskUserQuestion` picker tool, the skill specifies one short header of at most 12 characters, such as `Model`, `Style` or `Approve`, and one clear question sentence. It calls for 2-4 options, each with a `description` naming the tradeoff in cost, quality, time or capability. Picker gates use `multiSelect: false`. The value `true` is only for cases where "select all that apply" makes sense, such as enabling features.